**Why promise chains are discouraged in v1 TypeScript MCP servers**

Code that chains `.then()` onto an HTTP call is "Harder to read and maintain", according to a comment in Anthropic's guide for building MCP servers in Node and TypeScript. The discouraged form looks like this:

```typescript
function fetchData(resourceId: string): Promise<ResourceData> {
  return axios.get(`${API_URL}/resource/${resourceId}`)
    .then(response => response.data);
}
```

For network requests and I/O, the alternative it always wants is async/await: `await` the `axios.get(...)` call into `response`, then `return response.data`. This advice comes from `node_mcp_server.md` in the mcp-builder skill (anthropics/skills), which applies only to projects already on v1 of `@modelcontextprotocol/sdk`.